A cloud provider can take about a minute to apply a new access setup, so verifying right away may fail even when the setup is right. In the Verification Portal for Claude Platform, this failure appears as “Couldn’t verify access” during the linking of an AWS account, Google Cloud project or Azure subscription. Pause for a minute before clicking **Try again**. If the error persists, the portal offers likely causes under the message, and you can review what you were asked to set up by clicking **Back to instructions**.